**Who must support `x-mcp-header` in MCP**

`x-mcp-header` is the Model Context Protocol (MCP) annotation, in revision 2026-07-28, that marks a tool parameter for mirroring into an `Mcp-Param-{name}` HTTP header. The obligations differ by role:

- Servers are free to use the annotation or not.
- Streamable HTTP clients MUST support it. When a tool definition includes it, they MUST mirror the designated parameter values into HTTP headers.
- Clients on other transports, such as stdio, MAY ignore the annotations entirely.